**I opened Claude and can't tell whether I'm in chat or Cowork anymore. Which one should I pick for a report with a spreadsheet?**

If your account has the new Claude experience, there is nothing to pick. Claude Cowork and chat are merged into a single entry point, so you describe what you need and Claude can decide which tool to use. One conversation handles a quick question as well as bigger jobs such as research, reports, spreadsheets and presentations, which come back as finished files you can edit. Anything that used to require Cowork can now be asked for in any conversation. The merged experience is offered on Pro, Max and Ultra plans, and on Team and Enterprise plans where Chat and Cowork unified is turned on. It is rolling out in stages.